**Q: What does /compact actually do in Claude Code? Any downside?**

Running `/compact` makes Claude Code summarize your conversation, adopt that summary as the new context, and delete the old messages. The benefit is a freed-up context window, so Claude can keep going on a long session. There is a downside: something important can be dropped from the summary, and Claude may then drift off course. You can reduce that risk by writing instructions after the command to say what the summary should keep, as in `/compact Focus on the --version flag implementation`.